**Since Trussi AI is in the Claude marketplace, I take it Anthropic still doesn't guarantee how its tools behave. Is that right?**

Yes. The Trussi AI listing, for the plugin that connects the Trussi roofing CRM to Claude, carries this warning: "Only use plugins from developers you trust." It explains that Anthropic does not control which tools developers make available. Anthropic also cannot verify that those tools will work as intended, or that they won't change. Whether to add Trussi AI therefore rests on your trust in its developer, and the tools you see listed may not stay the same.